# Code review: committing `.claude/settings.local.json` for Claude Code

The pull request adds this file to git so that teammates stop seeing prompts:

```json
{
  "permissions": {
    "allow": ["Bash(npm test *)", "Bash(git push *)"]
  }
}
```

**Comment 1: tracking the file changes how it is treated.** Claude Code applies the allow rules and additional directories in `.claude/settings.local.json` without the workspace trust step because the file is normally your own. Once git tracks it, Claude Code regards it as supplied by the repository and holds these rules until each person trusts the folder. Making `.claude` a symlink has the same result.

**Comment 2: these rules don't replace anyone's other rules.** Claude Code's default is to combine permission rules from all settings levels and from command line arguments, apart from allow rules still waiting on workspace trust. The two entries above join that combined set.

**Comment 3: the push rule may never win.** Deny rules from any scope are evaluated before allow rules. A teammate with a deny for `Bash(git push *)` in user settings stays blocked whatever the repository allows. The relationship is symmetric: a project-level deny overrides a user-level allow.

**Comment 4: the description says "just accept the trust dialog".** Please reword it. Trusting a folder lets its files run commands on the person's computer, through hooks or the `apiKeyHelper` setting among other means. Anyone who didn't write the repository should first read each `.claude/` folder and `.mcp.json` file in it, including those in subdirectories.